**Worked example: two members and the Claude for Microsoft 365 add-in**

Consider an organization that Anthropic has set up on the Enterprise Admin Console. Because it meets that condition, its admin can use the beta console setup for Claude for Excel, PowerPoint, Word, and Outlook, known together as the Claude for Microsoft 365 add-ins.

The admin starts by reviewing connection support and notes that the add-in doesn't support Bedrock Mantle or custom Bedrock base URLs. Next she turns on sign-in, which is off until an admin enables it, using the console where she already manages Claude Desktop. She sets the add-in's settings there too.

One member, Priya, opens Claude for Excel and signs in to the organization. The settings that the admin chose apply to her, since add-in settings cover members who sign in to this organization.

Another member, Tomas, opens Claude for Word and logs in with his own paid account, which is on a personal plan. Members can do this, and they can also change the add-in's connection. The admin's settings don't apply to Tomas, because he hasn't signed in to the organization. With his personal plan in use, his prompts and document content go to Anthropic.

The two members work for the same organization, and the account that each one used to sign in determined whether the console's add-in settings applied.